If you want Claude to remember something different about a Slack channel, or to change a routine it runs there, tell Claude directly in that channel; this is how Claude Tag updates channel memory and routines. An Owner who wants an overview opens the **Activity** page and looks at the **Memory** and **Scheduled work** tabs. Nobody other than an Owner can edit a memory entry or delete one.